1280x720 is the screenshot resolution that Anthropic recommends as a safe, practical default for most Claude computer use cases. Its May 13, 2026 guide, written for the Claude 4.6 family and Claude Opus 4.7, gives three reasons: the resolution uses about 80% of the pixel budget, stays well within both the long-edge and total-pixel limits of the API, and is a standard size that models have seen during training. Anthropic adds that it works well for modern web UIs and legacy desktop applications alike. For Opus 4.7, the guide suggests starting at 1080p instead.